Ahead of a big launch, the team behind a ticket-sales assistant wants to pay Anthropic for reserved throughput on the Claude API so that rush-hour traffic gets served first. An engineer remembers Priority Tier, the service tier whose requests are prioritized over all others, and looks for a way to buy it.

That purchase is no longer possible. Claude API service tiers are legacy, and Priority Tier capacity commitments are not available for purchase anymore. An organization that already holds a commitment can continue using Priority Tier through its contract end date. This team holds none, so its route to guaranteed capacity is to contact Anthropic sales at https://claude.com/contact-sales. In the meantime its requests run on the default standard tier, which has best-effort availability.